Text that a platform adds to a customer's Claude requests might be worked out by that customer under two conditions together: the customer holds the bucket, and the customer sends the requests. No Safety Case (a record the customer's team can read) has to exist for this to happen. A platform should leave secrets out of its system prompt, its tool definitions, its tool results, and other added text whenever it uses a customer's own bucket in Enterprise Frontier Safeguards (EFS).